# Questions about reading Claude Agent SDK traces

These answers apply to OpenTelemetry tracing in the Claude Agent SDK, a beta feature that needs `CLAUDE_CODE_ENHANCED_TELEMETRY_BETA=1` and a trace exporter. Names and attributes may differ in later releases.

**Where do I see how many tokens one model call used?**
Open its `claude_code.llm_request` span. One of these wraps every call to the Claude API, and token counts are among its attributes, together with latency and the model name.

**My `PreToolUse` hook ran. Why is there no span for it?**
The `claude_code.hook` span, which wraps the hooks for a logged hook event such as `PreToolUse`, depends on detailed beta tracing. Set `ENABLE_BETA_TRACING_DETAILED=1` and `BETA_TRACING_ENDPOINT` together. Expect a second effect, because the pair also alters the destination of your logs and traces.

**I made three `query()` calls against the same session. How do I view them together?**
Filter on `session.id` in your backend. Spans have that attribute by default.

**My spans have no `session.id`. What removed it?**
Look for `OTEL_METRICS_INCLUDE_SESSION_ID` set to a falsy value, which makes Claude Code omit the attribute. If you run Claude Code v2.1.300 or later, `gen_ai.conversation.id` on the main session's spans contains the session ID even with that variable off.

**I exported `TRACEPARENT` in my shell and started an interactive Claude Code session. Why did it not join my trace?**
`TRACEPARENT` carries the W3C parent trace context, and interactive CLI sessions ignore an inbound value. Use an Agent SDK run or `claude -p`, the two kinds of run that honor it.